A freelancer's wrapper owns two native things: the SDK object and the listener that receives its events. He is writing the teardown code and isn't sure which to release first.

According to the Zoom plugin's UI Integration Guide for Zoom Video SDK Windows, native resources are cleaned up in reverse order of creation. Its C++/CLI finalizer, the `!ManagedWrapper()` member that the garbage collector calls if Dispose wasn't called, deletes the native event handler first, then shuts down and deletes the native SDK object:

```cpp
!ManagedWrapper() {
    // Clean up in reverse order of creation
    if (m_pHandler) {
        delete m_pHandler;
        m_pHandler = nullptr;
    }
    if (m_pNative) {
        m_pNative->shutdown();  // SDK cleanup
        delete m_pNative;
        m_pNative = nullptr;
    }
}
```

Each pointer is null-checked before deletion and set to `nullptr` afterward. The guide notes that the handler, `m_pHandler`, must also be cleaned up along with the SDK object.